**Worked example: starting a proposal from four lines of notes**

The proposal-builder skill in Anthropic's Small Business plugin (GitHub repository anthropics/knowledge-work-plugins) begins with discovery extraction, the step that turns whatever a business owner captured about a job into a structured description. Its reference file, `small-business/skills/proposal-builder/reference/discovery_extraction.md`, covers the thinnest kind of input under the name "scrappy notes."

Suppose an owner sends Claude four lines typed on a phone. The skill counts that as enough to start, and as a better position than the owner writing the proposal from scratch.

Claude is told to extract what the notes contain first. It then lists what is missing as direct questions, keeping only the smallest set that would let the price be real. The skill's sample reply reads:

```
Enough here to draft the shape of it. Three things I need before the number
means anything:
  - Square footage of the space
  - Is the existing ductwork staying?
  - Any deadline you know about?
```

The length is deliberate. The guidance is "Three questions, not a form," and the reason given is that the owner is answering on a phone.

The skill also has a general test for when a gap, meaning a missing piece of information about the job, should be put to the owner as a question. Two conditions apply together: the answer materially changes the price, and the owner can get it quickly.